**Opening steps of an every-channel Claude Tag audit**

List Slack Workspaces is the first call in a full audit with the Claude Tag API (beta, Claude Enterprise organizations only). The sequence runs as follows:

1. Call List Slack Workspaces with `include_inherited` set to `true`.
2. Call List Slack Channels the same way for each workspace.
3. If the organization connected a Slack Enterprise Grid, also list the channels stored under the Grid's ID.

Read every page of each list.